**My Zoom Scribe integration is misbehaving and I'm guessing the Zoom plugin has no quick checklist for it, just long reference files. True?**

No, it has one. The `scribe` skill for Zoom AI Services Scribe, part of the partner-built Zoom plugin in the `anthropics/knowledge-work-plugins` repository, includes a file named `RUNBOOK.md`. Under its Operations heading, the skill describes that file as a "5-minute preflight and debugging checklist."

`RUNBOOK.md` also appears as the last of the skill's ten quick links, right after a separate troubleshooting file, `troubleshooting/common-drift-and-breaks.md`.